The operations lead at a brewery runs self-hosted Claude Managed Agents, with an agent that reads fermentation tank data. The data arrives through a Model Context Protocol (MCP) server, the kind of service that gives an agent tools for another system. Each reading dump is bulky, and she wants less of it kept. Her plan was a small script in the middle that trims every reply.

A setting already covers this. Among the MCP server settings of the self-hosted server is `mcp.max_result_bytes`, and lowering it reduces how much of an MCP tool result gets stored. Left alone, the server stores as much as 8 MiB.

Two related behaviors are worth knowing while tuning it. Long results are shortened, so the model might read only part of what's stored. A response over 8 MiB is refused, and the model reads an error in its place.